`Get`, `Update` and `Delete` on `client.Beta.Organization.ClaudeTag.Bundles.Credentials` act on one credential of a Claude Tag bundle. These beta methods of the Anthropic Go SDK take a `credentialID` string and send GET, POST and DELETE respectively to `/v1/organizations/claude_tag/bundles/{bundle_id}/credentials/{credential_id}`. The first two return `*anthropic.BetaClaudeTagBundleCredential`, but `Delete` has a separate type, `*anthropic.BetaClaudeTagDeletedBundleCredential`.

```go
client.Beta.Organization.ClaudeTag.Bundles.Credentials.Get(ctx context.Context, credentialID string, params anthropic.BetaOrganizationClaudeTagBundleCredentialGetParams) (*anthropic.BetaClaudeTagBundleCredential, error)
client.Beta.Organization.ClaudeTag.Bundles.Credentials.Update(ctx context.Context, credentialID string, params anthropic.BetaOrganizationClaudeTagBundleCredentialUpdateParams) (*anthropic.BetaClaudeTagBundleCredential, error)
client.Beta.Organization.ClaudeTag.Bundles.Credentials.Delete(ctx context.Context, credentialID string, params anthropic.BetaOrganizationClaudeTagBundleCredentialDeleteParams) (*anthropic.BetaClaudeTagDeletedBundleCredential, error)
```